Where does a postponed web fetch result appear on the Claude API? If Claude called the server tool directly and in parallel with a client tool, its result block comes first in the next response, answering the `server_tool_use` `id` from the previous one. Newly generated content and a fresh `stop_reason` follow. This happens because the API adds the client results to the still-open assistant turn and runs the waiting tool (for paused code execution, it resumes the code). The trigger is the developer's `tool_result` blocks.